**Q: Throwaway test VMs, keys change constantly. Any way to skip the host key check with Claude Desktop's built-in SSH client?**

There is, under three conditions together. The host's entry in `~/.ssh/config` sets `StrictHostKeyChecking no`, sets `UserKnownHostsFile` to `none` or `/dev/null`, and sets no `RevokedHostKeys`:

```
Host test-vm
    StrictHostKeyChecking no
    UserKnownHostsFile /dev/null
```

With an entry like that, the built-in client connects the SSH remote session without checking the host's key. The tradeoff is in sign-in: Claude Desktop shows neither a password prompt nor a one-time code prompt for such a host, so you need a key or the SSH agent. The built-in client also skips passphrase-protected identity files, so load such a key into the agent.